**Help-desk tickets the morning after**

A ski resort's IT developer logs a lift-operations manager out of Claude after a suspicious message. Next day the manager reports that her home computer is logged out of her personal plan, and that her phone is no longer accepted for sensitive actions.

Both effects are expected from `POST /v1/organizations/users/{user_id}/sign_out`, the beta Claude Enterprise Admin API endpoint (scope `write:members`). It ends all sign-in sessions on every browser and device. It also ends every trusted device, meaning a browser, computer, or phone that the person registered as trusted for sensitive actions. Sessions and trusted devices attach to the person's account, so her other organizations and any individual plan are affected too.

The help-desk reply can tell her that she keeps her seat and role, can sign in again right away, and must register each trusted device again.